**"Unexpected error while invoking tool" in Claude**

"Unexpected error while invoking tool", followed by the tool's name, is an error Claude shows on claude.ai or in the desktop app when a connector appears connected and signed in but one of its tool calls fails. It means Claude's call reached the connector's MCP server and the server returned an error result for it. Since a failed tool call isn't a connection failure, there is no `ofid_` reference ID, the identifier that accompanies connection errors.